**Q:** A colleague at my elementary school mentioned an Anthropic course about AI for teachers. Where is it, and does it finish with any kind of test or do you just click through to the end?

**A:** Your colleague likely means AI Fluency for pK–12 Educators, a course offered on Claude Academy. It does finish with an assessment: the last step is a final Course Quiz. That quiz goes back over the meaning of AI Fluency, the limits of generative AI, the 4Ds in classroom and school scenarios, and protecting student data when you use AI tools. Passing it, with a score of 80% or higher, is what adds a completion badge to your account.